Message threads and tools each have rules of their own when combined with Resumable Messages, the Claude API beta (header `resumption-2026-10-08`) that resumes a paused turn. For tools, one consequence shows up at the stop reason `tool_use`: the application adds that response's `content` to the turn's `assistant` message and then follows the client tool rules, because earlier responses in the turn can contain tool calls too. At `refusal` or `schema_enforcement_failed`, the response's tool calls must not be run. Message threads have a separate set of rules to check before combining them with the beta.